A furniture retailer's catalog tool bundles writing rules with product data tables and sample layouts for Claude. The folder occupies 48 MB on disk, but it zips down to 11 MB, and the developer's pre-upload check measures only the archive.

That check tests the wrong number. The folder is headed for the Claude API as a custom Agent Skill, an uploaded bundle of instructions, scripts and resources, and the maximum upload size for a Skill is 30 MB. The limit counts all files combined and uncompressed. A Skill can be uploaded as a zip archive or as individual files, but compression does not help meet the limit, and keeping each file small does not either.

The check should add up the uncompressed sizes of everything in the bundle, `SKILL.md` included, and fail unless the total is under 30 MB. This folder needs more than 18 MB trimmed.